**Memo to a platform team: clean credentials don't close the API route**

To the engineers who maintain our spawn script for self-hosted Claude Managed Agents (beta):

The credential handling in the script is correct. The poller, `ant beta:worker poll --on-work`, calls it for each claimed work item with `ANTHROPIC_SESSION_ID`, `ANTHROPIC_WORK_ID`, `ANTHROPIC_ENVIRONMENT_ID`, and `ANTHROPIC_ENVIRONMENT_KEY` set. `ANTHROPIC_BASE_URL` is present only on hosts where we set it ourselves. Our `docker run --rm` forwards the three IDs, the base URL, and `ANTHROPIC_WORK_SECRET`, the secret issued for that session, which the worker uses to authenticate. The environment key never leaves the host. If the launcher changes, keep to those five variables and don't pass the script's full environment.

That protects our key. A separate gap remains: a sandbox that can reach `api.anthropic.com` can send data out through it. Code inside doesn't need any credential from us, since it can use a Developer API key of its own. With that key it can call features that contact other servers, the MCP connector among them.

Someone proposed switching to `cma-sandboxes`, Anthropic's Helm chart for running one pod per session on Kubernetes, as the fix. The chart doesn't prevent this. Its limits apply to the hosts that a sandbox reaches, and the content sent to those hosts is outside them.

The work to schedule has two parts that go together:

- Place a proxy outside each sandbox, and have it forward that session's API calls and no others.
- Block all remaining routes from the sandbox to the API.

The NVIDIA OpenShell sandbox example in `anthropics/claude-quickstarts`, under `managed-agents/self-hosted-sandboxes/openshell`, demonstrates this with a spawn script like ours.